Kenji's colleague showed him a Claude Academy lesson displayed inside a Claude conversation, pictures included. When Kenji discussed the same lesson with Claude, he received only text and a link.

What his colleague saw comes from `show_content`, one of the Claude Academy connector's tools. It presents one course, lesson, tutorial, or use case from Anthropic's free learning site. In apps that support it, the item appears as an interactive card where it can be read with its images. Not every app can show the card; the others get the item's text and link, the same as with the `get_content` tool.

Claude usually shows the card when someone asks for the item itself, so Kenji should try "Show me that lesson." Claude may ask his permission first. If his app has no card, the link opens the item on academy.claude.com.